Rillet is a plugin listed in the Claude marketplace at claude.com/marketplace/plugins/rillet. Its listing sums it up as "Search, analyze, and act on your Rillet ERP data", where ERP stands for enterprise resource planning. The plugin does this by connecting Claude to the user's Rillet general ledger, so Claude can look up the data held in Rillet, analyze it and take action on it.